**How We Claude Code**

"How We Claude Code" is an Anthropic Code with Claude workshop in `how-we-claude-code/` of the GitHub repository `anthropics/cwc-workshops`. It walks through an AI-assisted product workflow in three phases. The first goes from interview to spec. The second produces four divergent design explorations as static HTML. The third is a Vite + React app whose components emit a machine-readable DOM contract, which lets an agent or CI (continuous integration) verify them at runtime.